A final paragraph that lists next steps, or says "let me know when…", describes work that has not happened. In an unattended run, Claude Fable 5 can be instructed to treat such an ending (likewise a plan, analysis, question or promise) as a cue to carry the work out now through tool calls. Proposing follow-ups after completion is still fine. Stopping is reserved for a completed task or a block that only user input can clear. These rules come from the suggested system reminder for autonomous pipelines.